**How do I decide what my agent is allowed to do in Claude Managed Agents?**

*I'm new to this. When a session runs, does Claude just get every tool Anthropic has?*

No, you pick them. Claude Managed Agents (in beta) offers built-in tools that Claude can use on its own during a session, but the agent configuration determines which ones are available. You list them in the `tools` array at agent creation. This Python SDK call includes the built-in toolset and switches one tool off:

```python
agent = client.beta.agents.create(
    name="Coding Assistant",
    model="claude-opus-5-6",
    tools=[
        {
            "type": "agent_toolset_20260401",
            "configs": [{"name": "web_fetch", "enabled": False}],
        },
    ],
)
```

You choose the available tools, and Claude uses them autonomously inside the session.